**When onboarding runs in the re:Invent 2025 long-horizon coding agent demo**

Whether Claude Code starts an onboarding flow in Anthropic's long-horizon coding agent demo depends on the user's opening message. If it names a specific task, the instruction is to skip onboarding entirely. If it is a greeting ("hi", "hello"), "help", "get started", "setup", "how do I use this", or anything else without a concrete task, the instruction is to run the flow. This rule comes from CLAUDE.md, the context file for Claude Code sessions in anthropics/riv2025-long-horizon-coding-agent-demo, an archived repository that was built for the AWS re:Invent 2025 demo.